**How do I get my old Claude Science work into Claude, and do I lose the originals if I do?**

You pick what to bring. With Claude Science (beta) moving from its standalone app into Claude, Anthropic's December 2, 2026 changelog says you choose which chats, projects, and artifacts to copy over to Claude. One condition applies: your admin may need to turn this on before you can copy. Because it is a copy, nothing is removed from the standalone app's side. In the changelog's words, "The originals stay where they are."